A sandboxed shell command in a Claude Desktop Code session that reads a file beyond the session's working directories may pause for the user's approval, including when the session is in bypass permissions mode. Two conditions together produce this prompt. Claude Code's `sandbox.autoAllowBashIfSandboxed`, the setting that lets most sandboxed commands run unprompted, is off, which is its default. The other condition is that the key restricting reads outside the working directories, `blockReadsOutsideWorkingDirectories`, is turned on.